**`claude-haiku-4-5` in the Cookbook "JSON mode" notebook**

`claude-haiku-4-5` is the ID of Claude Haiku 4.5, a legacy model, and it is the model set in the Claude Cookbook notebook "Prompting Claude for 'JSON mode'" (published March 3, 2024):

```python
MODEL_NAME = "claude-haiku-4-5"
```

The notebook picks it because it demonstrates assistant-message prefill, where a request ends with an assistant message, and this is the only model that accepts such requests. Swapping in a current model, even Claude Haiku 5.5, makes the prefilled requests fail with a 400.